**`handle_item()` with no arguments**

`handle_item()`, called without arguments on a Python `EnvironmentWorker`, reads the `ANTHROPIC_*` variables that a spawn script forwards into a per-session sandbox in self-hosted Claude Managed Agents (beta). It authenticates with `ANTHROPIC_WORK_SECRET`, the credential Anthropic issued for the session, so the client is created without a credential:

```python
import asyncio
from anthropic import AsyncAnthropic
from anthropic.lib.environments import EnvironmentWorker


async def main() -> None:
    async with AsyncAnthropic() as client:
        worker = EnvironmentWorker(client, workdir="/workspace")
        await worker.handle_item()


asyncio.run(main())
```

Running on the secret alone requires Python SDK 1.5.0 or later.